**Q: `claude update` says "did not return a version". How do I see what's going wrong?**

Ask the Claude Code download server directly and look at what comes back. This applies whether the message came from `claude update` or `claude install`:

```bash
curl -s https://downloads.claude.ai/claude-code-releases/latest
```

In PowerShell, type `curl.exe` in place of `curl`:

```powershell
curl.exe -s https://downloads.claude.ai/claude-code-releases/latest
```

The output should be a version number. If it is anything else, allow `downloads.claude.ai` through your network filter or proxy. After that, retry the update or install that failed.